A dental hygienist in Recife with a Claude Pro plan wants an assistant she can send voice messages to between patients. She knows nobody who could invite her, so the Claude Duet waitlist is her way in.

1. Go to claude.com/product/claude-duet and select "Join the waitlist."
2. Enter your name and email address. If you already use Claude, give the address on your Claude account.
3. Choose your Claude plan and phone type, iPhone or Android. You can optionally say what you do and what you'd hand off first.
4. Select "Submit."

People are added gradually, and an email arrives when it's your turn, with no guaranteed date. Access is tied to the email address you enter. Claude Duet is a research preview for Pro, Max, and Ultra plans in the US, India, Indonesia, Brazil, and Japan.